**I only care about token counts from my Claude API caching test. Why would its target environment matter?**

Because the request brings its tools along. A cache probe checks prompt caching by sending one representative request twice with identical bytes, and it is written for your project's own stack. Running it may therefore execute the project's tools for real, whatever you intended to measure.

Go through the tools in that request before the first run. If any of them mutate state, say one that adjusts inventory counts or posts a message to a team channel, point the probe at a scratch environment where those changes do no harm. The probe spends real tokens wherever it runs, so get approval first in either case.